`agent.subagent_stream` and `file.upload` are two spans that can go missing from a custom OpenTelemetry collector when the Claude for M365 task pane closes or reloads mid-turn. Normally the add-in ends the turn's open spans with an error status and sends them, the prompt's span first. It does not end the `agent.subagent_stream` span of a model call that a tool makes, or the `file.upload` span of an upload in progress, so neither is sent. Delivery overall is best effort: some Office apps close the pane without notifying the add-in, and then nothing is sent.